**An app listing that hides its maker**

A two-person company sells a meeting-notes organizer for sales teams. Hoping for more installs, they shrank their logo to a footnote and designed the landing page to resemble an official Anthropic release. Support emails now arrive addressed to Anthropic.

The organizer is built on Claude Managed Agents (beta), and the branding guidelines for partners address this directly: a product should maintain its own branding and should not appear to be Claude Code, Claude Cowork, or any other Anthropic product. Using only allowed names does not settle it, because the rule concerns what the product as a whole appears to be.

The fix is to put the company's name, logo, and look back in front. Mentioning Claude stays optional. If the organizer's agent already has a name, "{YourAgentName} Powered by Claude" is an allowed way to credit it.